Earlier in the day, a developer at a subtitle-editing service pointed her terminal at a test endpoint with a throwaway token. Now she has to restore the production database from the same window, using Docker Compose.

Those leftovers matter in self-hosted Claude Managed Agents. If `ANTHROPIC_BASE_URL`, `ANTHROPIC_API_KEY`, or `ANTHROPIC_AUTH_TOKEN` has a value in the terminal, Compose passes it to the server, and the server uses it for model calls. Her restored stack would then call models with the test settings. She clears all three first:

```bash
unset ANTHROPIC_BASE_URL ANTHROPIC_API_KEY ANTHROPIC_AUTH_TOKEN
```

From then on, she runs every `docker compose` command of the restore in this terminal, and avoids switching to another window where the variables may still be set.